**Matcher for a `ui.render` hook (Claude Code mods)**

A matcher is the filter that a Claude Code mod passes as the second argument to `on` when it registers a hook. For the `ui.render` event, which Claude Code fires each time it is about to draw a render site (a place a mod can draw, such as a pane or the spinner), the matcher picks the site. With `{ component: 'Pane' }`, the JavaScript hook below runs only for panes.

```javascript
on('ui.render', { component: 'Pane' }, async ($, e, next) => {
  return next(e)
})
```